**Q: I do a lot of research calls through GLG and I keep switching between windows to find what someone said. A colleague mentioned a GLG plugin for Claude. Does it only cover a general pool of transcripts, or can I look back at my own calls too?**

It covers both, according to the GLG plugin's listing in the Claude marketplace. The listing names three activities. Users can search thousands of expert transcripts, they can explore insights across industries, and they can review content from their own research calls. All three, the listing says, happen "without leaving your workflow." The tool list matches that description: Search Library and Library Transcript work with the library, while My Calls and Search My Calls work with the user's own calls.